**Is there a model where GitHub mounting is out of beta?**

No model offers it outside beta. Whichever supported Claude model an agent runs on, from `claude-haiku-4-5-20251001` to `claude-fable-5-2`, cloning a repository into the sandbox and opening pull requests in Claude Managed Agents remain beta capabilities. Using them therefore involves a beta header, the mechanism that grants access to features not yet in the standard API. For GitHub access the required value is `managed-agents-2026-04-01`.